A clinic student working out a deadline in Cook County has more to check than the statewide Illinois Supreme Court Rules, since the Circuit Court of Cook County keeps separate General Orders and local rules of its own. Local rules must always be confirmed, according to the computation-of-time reminder in `IL.md`, the Illinois plausibility-bands file of the Claude for Law School Clinics plugin in Anthropic's claude-for-legal repository.